**Q: If I add the clear-thinking edit with no options, Claude's earlier reasoning gets stripped and I save tokens, correct?**

Not on every model. In the Claude Cookbook's cost optimization notebook (August 9, 2026), the `clear_thinking_20251015` edit keeps all prior thinking by default on the Sonnet model the notebook runs (its `SONNET` constant). Adding it with default settings therefore doesn't change the request.

This edit belongs to context editing, a Claude API beta called through `client.beta.messages.create` in the Python SDK with `betas=["context-management-2025-06-27"]`. The notebook passes it in its bare form:

```python
context_management={"edits": [
    {"type": "clear_thinking_20251015"},
    {"type": "clear_tool_uses_20250919"},
]}
```

That default is stated for the notebook's Sonnet model only, so measure on the model you use before counting on savings.